During a code review, an engineer sees `global.anthropic.claude-fable-5-1`, the ID of Claude Fable 5.1 on Amazon Bedrock (bedrock-runtime), and a teammate raises aliases and pinned snapshots as topics to understand before approving the change. Claude Platform explains those two concepts, together with model IDs in general, on one page. Its title is "Model IDs and versioning", and its address is https://platform.claude.com/docs/en/about-claude/models/model-ids-and-versions.